The `payload.object` of a `meeting.rtms_started` or `webinar.rtms_started` webhook holds six fields: `meeting_id`, `meeting_uuid`, `host_id`, `rtms_stream_id`, `server_urls` (a `wss://` address) and `signature`. The enclosing payload also has `account_id`. Zoom sends these webhooks when an RTMS media stream starts, and the Zoom plugin for Claude gives this meeting example:

```json
{
  "event": "meeting.rtms_started",
  "payload": {
    "account_id": "abc123",
    "object": {
      "meeting_id": "123456789",
      "meeting_uuid": "AbC123...",
      "host_id": "user123",
      "rtms_stream_id": "stream123==",
      "server_urls": "wss://rtms-sjc1.zoom.us/...",
      "signature": "pre_computed_signature"
    }
  }
}
```